**Q: My understanding is that the science teacher plan from `k12-lesson-differentiation` keeps my lesson's phases and stays fairly short. Have I got that right?**

You have. In Anthropic's `k12-lesson-differentiation` skill, the integrated science lesson plan (`id: teacher_plan`) has a maximum of 5 pages, and its length budget is about 2,000 words rendered, which is the 5-page cap in practice.

The plan is organized by phase and reproduces the phase structure of your original lesson. An example sequence is Launch Phenomenon → Investigation → Sensemaking Discussion → Explanation Task → Synthesis → Exit Ticket. That sequence is only an illustration: the skill tells Claude not to invent phases that the original lesson doesn't have, so your plan follows your lesson's phases.